A touring band's manager asks a Ruby chatbot about the weather in San Francisco, then adds a second city while Claude is mid-task. The developer collects late additions in a list and intends to hand the list to the loop.

In the Ruby SDK's tool runner (beta), `feed_messages` injects follow-up messages before the loop continues. It takes a splat of messages, not an array, so each message is its own argument:

```ruby
message = runner.next_message

runner.feed_messages({role: "user", content: "Also check Boston."})

runner.run_until_finished
```

A list held in a variable is expanded with Ruby's splat operator, as in `runner.feed_messages(*follow_ups)`.

Placement matters. Between `next_message` calls, as above, `feed_messages` doesn't take over message history. Called from inside an `each_message` or `each_streaming` block, it does take over the history.